**Q: Zsh user. Exact commands for a clean Claude Code session? Will it mess up later launches?**

With no Claude Code session running, create an empty directory, move into it, and launch from the same shell. The commands are identical in Bash and Zsh:

```bash
mkdir -p ~/claude-clean/empty && cd ~/claude-clean/empty
CLAUDE_CONFIG_DIR=~/claude-clean/config claude --setting-sources user
```

`CLAUDE_CONFIG_DIR` points Claude Code at a fresh directory in place of `~/.claude`, and `--setting-sources user` turns off project configuration such as `.claude/settings.json`, `CLAUDE.md`, and `.mcp.json`. Later launches aren't affected, because written this way the variable applies to that one launch only. Managed settings still apply in the clean session.